An in-house developer at an architecture firm has his Windows app signing in and joining calls. Now he needs the program to keep running, respond to events, and shut down tidily when told to quit.

For the main application loop of a Zoom Windows SDK app, the partner-built Zoom plugin's Windows message loop guide, in Anthropic's knowledge-work-plugins repository, gives a blocking pattern built on `GetMessage()`, which waits when no message is queued. The SDK's callbacks travel as Windows messages, so this loop keeps them flowing. It breaks when the message is `WM_QUIT`, otherwise translates and dispatches the message, and calls `CleanUPSDK()` once the loop has ended.

```cpp
int main() {
    // ... initialize SDK, authenticate, join meeting ...

    MSG msg;
    while (GetMessage(&msg, nullptr, 0, 0)) {
        if (msg.message == WM_QUIT) {
            break;
        }
        TranslateMessage(&msg);
        DispatchMessage(&msg);
    }

    CleanUPSDK();
    return 0;
}
```